**A watershed report that takes an afternoon to build**

An environmental engineering firm wants an agent to read monitoring records, chase follow-up questions through many sources, and hand back a completed spreadsheet with a written report. Sessions would run for hours, and half-finished notes are of no use to the hydrologists.

When a project needs the highest available capability, Claude Fable 5.2 (`claude-fable-5-2`) is the Claude model to consider starting with. It is built for demanding reasoning and for long-horizon agentic work, where an agent pursues a goal across many steps. Typical uses are agent sessions lasting hours, multistep deep research, and analysis carried all the way to a finished document, spreadsheet or deck.

The watershed agent matches all three. Fable 5.2 is open to all customers, so the firm can build on it and benchmark it against past reports.